A developer moved from the payments team to the search team on Monday morning, but the weekly usage report that Noor builds still charges his afternoon work to payments. He had left the same terminal session open all day.

Claude Code terminal sessions signed in through the Claude apps gateway record `user.groups` in two places: on the OTLP resource, which describes the session's telemetry source, and again on each metric data point and event. When group membership changes while a session is open, the two diverge. Data points and events for usage after the session's next silent refresh show the new groups. The resource holds on to the old groups until the developer restarts Claude Code.

Noor's report grouped by the resource's copy. She changes the query to group by the `user.groups` attribute on the data point or event.